Three tools at a craft-supplies shop share a Claude API workspace: product blurbs, pattern translations, and a new yarn-substitution adviser. The shop's organization has a legacy zero data retention (Legacy ZDR) arrangement. The first two tools work, but the adviser uses a different model and receives a 400 `invalid_request_error`:

```text
In order to access this model, your organization or workspace must have data retention enabled.
```

Some Claude models require 30-day data retention, and a Legacy ZDR arrangement may not cover them. To use such a model with retention, the developer calls it from a workspace that has 30-day retention enabled.

The setting's scope is the thing to weigh. It covers the workspace's requests to every model, not only the one that required it. If the developer enables it on the shared workspace, the blurb and translation requests fall under 30-day retention as well.